**Anthropic.Vertex 1.1.0 (2026-12-18)**

Version 1.1.0 of Anthropic.Vertex, the Anthropic C# SDK's package for using Claude through Vertex AI, was released on 2026-12-18. It added one feature: support for token counting on the Vertex AI client. A project still on an earlier release, such as 1.0.6 from 2026-12-09, does not have this addition.